January 2026 appears twice in the specifications of Claude Sonnet 5. One appearance is the training data cutoff. The other marks how far the model's knowledge remains at its fullest and most dependable, which is useful to know when users ask about recent events. That second date, also January 2026 for Claude Sonnet 5, is named the reliable knowledge cutoff.